**How to open a notification channel from an MCP client**

Some notifications in the Model Context Protocol (MCP) do not belong to any particular request. To receive them under protocol version 2026-07-28, a client opens a long-lived channel by sending `subscriptions/listen`, whose message type is `SubscriptionsListenRequest`.

1. Look at what the server declares in `ServerCapabilities`, the object that describes its supported features. A `tools` entry means that the server offers tools to call. The form `{ "tools": {} }` is baseline support, while `{ "tools": { "listChanged": true } }` says that the server supports notifications for tool list changes.
2. Build a JSON-RPC request with all four required fields: `jsonrpc` set to `"2.0"`, an `id` of type `RequestId`, `method` set to `"subscriptions/listen"`, and `params`, which is a `SubscriptionsListenRequestParams` object.
3. Fill `params` with `_meta` and with `notifications`, where the client names what it opts in to. The server MUST NOT send notification types that the client has not explicitly requested.

This request asks for tool list changes and for updates to one file resource:

```json
{
  "jsonrpc": "2.0",
  "id": "listen-1",
  "method": "subscriptions/listen",
  "params": {
    "_meta": {
      "io.modelcontextprotocol/protocolVersion": "2026-07-28",
      "io.modelcontextprotocol/clientInfo": {
        "name": "ExampleClient",
        "version": "1.0.0"
      },
      "io.modelcontextprotocol/clientCapabilities": {}
    },
    "notifications": {
      "toolsListChanged": true,
      "resourceSubscriptions": ["file:///project/config.json"]
    }
  }
}
```

The `_meta` block carries the protocol version, the client's name and version, and the client's capabilities, which are empty in this case.